For building and deploying agents at scale, Anthropic offers a suite of composable APIs named Claude Managed Agents. One company that has built a product feature on these APIs is Notion, the collaborative AI workspace. The feature it shipped on that foundation is called External Agents, and it lets Notion's customers work with Claude agents natively in their workspace.